`groups_claim` names the token claim that lists a caller's groups on a self-hosted Claude Managed Agents server. It defaults to `groups`, and a name beginning with `/` is a JSON Pointer into nested claims. The groups are compared with the `group` and `role` pairs in `roles`, a field of the same `auth.issuers` entry:

```yaml
roles:
  - group: platform-admins
    role: admin
  - group: "dev-*"
    role: developer
```

A group matches exactly or as a pattern, where `*` is any run of characters and `?` is one character. The roles are `admin`, `developer` and `user`, and the highest match wins.